Expecting one row per day, a developer at a dance-studio scheduling app gets a single row per model for the entire two weeks of Claude usage. The request to `GET /v1/organizations/analytics/usage` had `group_by[]=model` and nothing about time.

The beta Usage and Cost Analytics API applies no default `time_bucket_width`. When the parameter is absent, every combination of `group_by[]` values becomes one row totaling the full range. Setting it to `1m`, `1h` or `1d` divides the data by time, and `ending_at` is then required:

```
starting_at=2026-09-01T00:00:00Z&ending_at=2026-09-15T00:00:00Z&time_bucket_width=1d&group_by[]=model
```

Empty buckets produce no row at all, so fourteen days may yield fewer than fourteen rows for a model. A chart that needs a point for each day has to supply the missing days itself. `/v1/organizations/analytics/cost` behaves the same way.